**Finding a session's runs without a list endpoint**

There is no endpoint in Claude Managed Agents (beta) that returns a session's workflow runs, so a client that restarts has to work them out from event history. Reopening the stream won't supply that history, since missed events aren't replayed. List the session's past events instead, and keep requesting pages, feeding each `next_page` into `page`, until the value is `null` or absent. Select the events you need with one entry for each event type in the `types` filter, written `types[]` in curl, `--type` in the CLI, and `Types` in C# and Go.